**Can a TRES ledger link filter on contract calls or a specific tx hash?**

It can. The `tres-ledger-link` skill in the TRES Finance plugin for Claude Code lists several comma-joined multi-select filters for this. `functions` takes decoded function names, `methodIds` takes 4-byte hex method IDs such as `0xa9059cbb`, and `transactionHash` takes one or more transaction hashes. Four related filters take IDs: `assets`, `automations`, `applications` and `protocols`. One caution applies to hashes: when `transactionHash` is set, the TRES Finance dashboard ignores any date filter. A method filter looks like this:

```
?methodIds=0xa9059cbb
```